**Q: The GetWhys plugin for Claude is a connector plus one skill, correct?**

Yes, the GetWhys listing in the Claude marketplace shows two included components. One is a connector named Getwhys, which connects to `api.getwhys.io`. The other is a skill named `validate-gtm-output`, where GTM stands for go-to-market. That skill is described as grounding go-to-market work in real buyer interviews, personas, brand voice, and messaging frameworks from GetWhys. Note the spelling difference: the plugin is written GetWhys, while its connector appears as Getwhys, with a lowercase w.